Sometimes a developer working with the Claude API can't say exactly which task Claude will be given, or what its parameters will be. A workflow, with its predetermined steps aimed at one specific problem, is not the fit there. That uncertainty calls for giving Claude a goal along with tools and expecting it to work out how to finish the job, which is the agent strategy.